For the "No LLM gateway" error in Claude Code, when you exported the gateway in your terminal, use a terminal where the gateway variables are exported, change to the folder the message names, and run the respawn command it printed. The background session restarts from its saved conversation. For example:

```bash
cd ~/project
claude respawn abc12345
```

The gateway reaches the session only when the supervisor was itself started from a shell that exported the same gateway. If it wasn't, restart the supervisor from that terminal, then respawn again.